**Claude Desktop's restart after downloading an update**

The automatic update restart in Claude Desktop, including third-party (3P) deployments, installs an update that has already been downloaded. It happens after 10 minutes in which no Claude window is in use and no task is running. An export or import that someone started also holds it back until that operation finishes. What follows depends on the platform: on macOS the app reopens by itself, while on Windows it may remain closed until a person opens it again.